The cost-concentration chart for WideSearch, a benchmark of broad web-research tasks, comes from its own run, separate from Anthropic's 200-problem WideSearch run. It used 20 problems with 3 runs per problem on August 3 to 4, 2026, and was costed from per-request billing records. The chart, part of Anthropic's Claude Platform guide "Optimizing for cost and intelligence," covers 59 of the 60 runs. The sixtieth run was billed $10.91 USD of the $432.31 USD total, but no cost was recorded with its result, so it is not included.